**I'm moving my Claude Managed Agents scripts from raw HTTP calls to the SDK and the `ant` command-line tool. Where do I paste the beta header now?**

Nowhere. Both the SDK and the `ant` CLI attach the Claude Managed Agents beta header automatically. The requirement still exists, since the product is in beta and every request to a Managed Agents endpoint must carry the header, but those tools satisfy it on your behalf.

Only the scripts that keep making raw HTTP requests have to add it by hand:

```
anthropic-beta: managed-agents-2026-04-01
```

For those remaining calls, follow a feature's own documentation page instead whenever it gives other header instructions.